**What happens when `server_timeout_minutes` is reached**

`server_timeout_minutes` caps how long the server works on a beta Messages API request. A request still running at that point ends in a `timeout_error`. If the request has `resumption` enabled, the setting that pauses a turn at a limit, it ends with `stop_reason: "server_timeout"` instead. There are two exceptions: the request has no new output, or the server cannot stop it cleanly. A client that enables `resumption` can set its own timeout to the same value.

```json
"server_timeout_minutes": 20,
"resumption": {"type": "enabled"}
```